File size grows with cases x reps (repeat runs per case) x rounds when bulky content is embedded in an HTML page for an eval hillclimb on a Claude app. Keeping the page small means displaying only the artifact a grade rests on and linking everything else heavy: transcripts, tool results and large artifacts. Custom hillclimb results pages follow this link-first rule, and they add a side-by-side transcript comparison only on the user's request.